From a hotel during a trade show, an engineer at a drone-mapping firm tries to run the script that edits which networks may reach the firm's Claude organization. The plan is to add the hotel's address so that a demo works. The restriction is already in force, and the hotel isn't on the list.

The IP allowlist applies to the calls that manage it. While the allowlist is on, requests to the IP allowlist endpoints of the Claude Admin API (beta), both reads and updates, must come from an address on the list. The engineer has to run the script from a listed address, such as a machine at the office.

The protocol matters as well, because IPv4 and IPv6 each need their own range. An entry such as `198.51.100.0/24` covers IPv4 traffic, and requests sent over IPv6 need a separate entry such as `2001:db8::/48`.